"Configure files" is the icon in a Claude project that controls which files and folders of a connected GitHub repository Claude analyzes. It works best with a strategic selection. Include the key files and directories that are central to the current task or project, and avoid selecting unnecessary files. A lean selection has two benefits: it keeps the content within token limits, and it maintains focus.